`cmdClient.send()` sends a command over the command channel in the Zoom Video SDK for Web, where `cmdClient` is the object returned by `client.getCommandClient()`. With only a message, it broadcasts to all participants in the session. With a `userId` as the second argument, it goes to that one participant. Both forms appear in the Zoom plugin in Anthropic's knowledge-work-plugins repository:

```javascript
cmdClient.send(message);         // broadcast to all
cmdClient.send(message, userId); // targeted
```